**How Anthropic's Data Processing Addendum is accepted**

Anthropic's Data Processing Addendum (DPA) is accepted through the Commercial Terms of Service. When a customer of a commercial product, for example Claude for Work or the Claude API, accepts those terms, the customer also accepts the DPA. One exception matters: if Claude is accessed via a third-party platform or service provider, that use of Claude is governed by the third-party platform's terms of service.